**Branching guide: what happened when you tried to open the Claude Console?**

This guide covers Claude Models on Google Cloud (Anthropic managed). Find the branch that matches your experience.

**A. You tried signing in with your email address.** That method doesn't exist for this Anthropic organization. Go to the Claude page in the Google Cloud console and click **Open Claude Console**. Of the predefined IAM roles, the one that permits this is `roles/claude.admin` on the project.

**B. Google showed a consent screen.** Pick the same Google account that you use in the Google Cloud console. Look for a checkbox that reads **See, create, edit, and delete your Anthropic-managed Claude Platform resources**. If it's there, select it before clicking **Continue**.

**C. The Claude Console couldn't connect and asked for another try.** Skipping the checkbox in branch B produces this result. Try again and select it.

**D. Google showed "Access blocked".** The page has an error code such as `access_not_configured` or `admin_policy_enforced`, and it may include your administrator's message or a way to request access. An administrator with the **Service Settings** privilege lifts the block by allowing the app in the Google Admin console. One setting behind such blocks is **Unconfigured third-party apps**, found at **Security > Access and data control > API controls > Settings**: unless its value is **Allow users to access any third-party apps**, Google can block you in place of asking for consent. Administrators who restrict Google services might need to allow the app as well.

**E. No consent screen appeared.** That's expected with Workforce Identity Federation sign-in. The screen concerns the Claude Console alone; API and SDK calls from your own code are outside it.